Getting Claude Sonnet 5.6 to call a particular tool relies on prompting and a strict schema, because the Claude API rejects a forced `tool_choice` (type `any` or `tool`) for this model. Tell the model in the prompt when the tool applies. In the tool's schema, stay within the JSON Schema subset that strict tool use supports, and set `additionalProperties: false` on each object. Then add `strict: true` to the tool and send `tool_choice: {"type": "auto"}`. A call isn't guaranteed, so include a code path for responses that answer directly.